**Q: I'm building Q&A over annual reports. Do I need to extract plain text first and lose the charts? And how can users check where an answer came from?**

You can send the PDFs themselves. PDF support on Claude Platform lets Claude read the text, pictures, charts and tables in them, so the visual parts of a report are available along with the prose.

For checking answers, use Citations. With that feature, Claude's answers about your documents cite the exact passages that support each claim, which gives a reader a specific place to look. The two features do different jobs: PDF support is about what Claude can read, and Citations is about tying claims back to document passages.